A newly found latency lever on Claude Platform is treated like any other candidate. Its own documentation page is read first, and it is then placed in one of three kinds according to what it changes. Request and display settings leave the model's capability alone, loop and output changes alter what the model sees or writes, and tradeoffs exchange dollars, capability or answers for seconds. It must meet the same eval rule as known levers, and no kind skips the eval.